`local-business-get-started` is the setup skill in the Windsor.ai for Local Business plugin for Claude. It covers signing in to the Windsor.ai MCP server and connecting Google Business Profile locations. It also covers connecting the business's social accounts, such as Instagram, TikTok and its Facebook Page. The stated aim of the skill is to get the user to a first answer.